**Checking one task without waiting for all 12**

Twelve tasks and roughly 5-8 minutes make up a complete eval pass on the starter agent. A narrower check names a single task ID or several:

```bash
uv run evals --agent starter --task F3
uv run evals --agent starter --task F1,F2,F3
```

Dropping `--task` brings back the whole suite, and a before-versus-starter view against the original agent comes from `uv run evals --compare starter`. All of these are eval commands of Anthropic's StockPilot workshop, located in the `agent-decomposition` folder of anthropics/cwc-workshops.